A tutoring agency's developer has a working Python function, `get_session_fee`, and tried to tell Claude about it by listing only its name. The Claude API's tool use feature takes a fuller description.

In Anthropic's example customer support chatbot (Anthropic Python SDK, `claude-opus-5-6`), each entry in the `tools` list given to `messages.create` has three keys. `name` identifies the tool, here `"get_quote"`. `description` says what it does and returns: "Calculate the insurance quote based on user input. Returned value is per month premium." `input_schema` lays out the arguments. The agency's entry follows the same shape:

```python
TOOLS = [
    {
        "name": "get_session_fee",
        "description": "Calculate the tutoring fee. Returned value is per session.",
        "input_schema": {
            "type": "object",
            "properties": {
                "subject": {"type": "string", "description": "The subject taught."},
            },
            "required": ["subject"],
        },
    }
]
```

The list is then sent as `tools=TOOLS`.